**Q: I'm building a log viewer for Claude Managed Agents. Which events show what the agent is doing and how many tokens each model call uses?**

Agent events show activity: `agent.message`, `agent.thinking`, `agent.tool_use` / `agent.tool_result`, `agent.mcp_tool_use` / `agent.mcp_tool_result` and `agent.custom_tool_use`. `agent.thread_context_compacted` marks automatic context compaction, and multiagent sessions add `agent.thread_message_received` / `agent.thread_message_sent`.

Token counts come from span events, which exist for observability. `span.model_request_start` and `span.model_request_end` cover model requests, with `model_usage` token counts. Outcome grading is tracked by `span.outcome_evaluation_start`, `span.outcome_evaluation_ongoing` and `span.outcome_evaluation_end`.